Choosing a block by hand is one way to tell Claude prompt caching where to stop, and it matters when placement has to be precise. If precision isn't needed, the Claude API can make the choice and put the breakpoint on the last block that can be cached. The developer then marks no individual block in `system`, `tools` or `messages`. This behavior comes from passing `cache_control` at the top level of `messages.create()`.